**Zoom IQ scope for indicators settings**

The Get indicators settings API exists in a current version and in a version marked [Deprecated]. Among the Zoom IQ permissions in the classic OAuth scopes reference of the partner-built Zoom plugin for Claude, both versions appear under an admin read scope labelled "View all account settings information", and they are its only entries. The name of that scope is `iq_account:read:admin`.